**Questions and answers: reading Claude API costs day by day**

*How can an organization retrieve a report of its Claude API costs?*

Anthropic's Claude API has an endpoint for this, named Get Cost Report. A GET request to `/v1/organizations/cost_report` returns a report of what the organization's use of the Claude API has cost.

*How is the report divided over time?*

It is divided by day. Anthropic's documentation says that the costs are "aggregated into daily buckets", where a bucket means a time interval whose costs are combined. An organization that wants to compare its Claude API costs on one day with those on the next is therefore asking at the same granularity that the report uses.

*Which currency does the report use?*

Get Cost Report gives costs in USD, or US dollars.

*Whose costs appear in it?*

The report concerns the organization's costs. Anthropic's wording is "your organization's Claude API costs".

*Does the endpoint carry a status label?*

Yes. In Anthropic's API reference, on the page titled "Cost Report", the description of Get Cost Report begins with "[Legacy]". Anyone writing code against `GET /v1/organizations/cost_report` is calling an endpoint that Anthropic has marked as legacy.